**Deadlines that stop applying**

A settlement, a withdrawn motion, or a client's decision to drop the matter can leave a law school clinic with a deadline that no longer applies even though the work was never completed. The legal-clinic plugin (anthropics/claude-for-legal) treats this differently from marking a deadline done: the deadline is closed without completion, and the reason must be written in the entry's `notes:` field. The `/deadlines` skill provides this through its `--close` mode, as in `/deadlines --close [id]`, where `[id]` identifies the deadline.